**Claude's default JSON reply in the "JSON mode" recipe**

The Claude Cookbook "JSON mode" recipe (March 3, 2024), which uses the legacy `claude-haiku-4-5`, opened by showing default behavior. Its prompt was "Give me a JSON dict with names of famous athletes & their sports." The reply held the requested dictionary, but a preamble (a line of introductory text) came first: "Here is a JSON dictionary with names of famous athletes and their respective sports:". Because of that line, the recipe extracted the JSON portion with code before parsing it.